**Q: Different people on our team need different MCP servers and skills in the Claude Office add-in. How do we vary that per user?**

Host a bootstrap endpoint and point the add-in at it. In Anthropic's claude-for-msft-365-install plugin, a bootstrap endpoint is the way to give the Claude Office add-in per-user MCP servers, skills, or dynamic config. The plugin has a command that builds the endpoint. Install the plugin first, skipping the marketplace line if it is already added:

```bash
claude plugin marketplace add anthropics/financial-services   # if not already added
claude plugin install claude-for-msft-365-install@claude-for-financial-services
```

Then run `/claude-for-msft-365-install:bootstrap` inside the session. The admin is the one who hosts the endpoint and directs the add-in to it.